Priya, a backend engineer, keeps a second terminal open just to check which git branch she is on while Claude Code works. She would prefer that information in the same window.

Claude Code's `statusLine` setting fits: it runs a command she supplies and renders the result as a status line below the prompt, with context such as the model, cost, or git branch. The key is unset by default, so no status line appears until she adds one. It can go in user, project, local, or managed settings, as an object with `type` set to `"command"` and a `command` string.

On a company machine, her command may not run. Only the value in managed settings, the ones her organization deploys, runs when `allowManagedHooksOnly` is on. The same holds when `disableAllHooks` is set outside managed settings.